**Code review: configuring LlamaIndex for Claude before loading documents**

A teammate is adapting the Claude Cookbook notebook "RouterQuery engine" (March 1, 2024), a Python example that routes questions between LlamaIndex query engines. Their draft:

```python
from llama_index.core import Settings, SimpleDirectoryReader
from llama_index.llms.anthropic import Anthropic

llm = Anthropic(model="claude-opus-5-5")
Settings.llm = llm
documents = SimpleDirectoryReader("data/paul_graham").load_data()
```

**Comment 1: the API key is missing.** The notebook hands the Claude API key to LlamaIndex through `os.environ["ANTHROPIC_API_KEY"]`, and it does so before creating the Claude Opus 5.5 object.

**Comment 2: no embedding model is defined.** Claude serves as the LLM here, while embeddings come from a separate HuggingFace model. Add `HuggingFaceEmbedding` with `model_name="BAAI/bge-base-en-v1.5"`.

**Comment 3: `Settings` is one third complete.** `Settings` is the LlamaIndex object that the notebook uses for configuration, and it assigns three attributes: `llm`, `embed_model` and `chunk_size`, the last with the value 512.

**Comment 4: the loader line is correct.** `SimpleDirectoryReader` is given the folder path, and `load_data()` returns the documents. Check that `data/paul_graham` exists locally and holds Paul Graham's essay "What I Worked On", which the notebook saves as `paul_graham_essay.txt`.

The revised version:

```python
import os
os.environ["ANTHROPIC_API_KEY"] = "YOUR Claude API KEY"

from llama_index.core import Settings, SimpleDirectoryReader
from llama_index.embeddings.huggingface import HuggingFaceEmbedding
from llama_index.llms.anthropic import Anthropic

llm = Anthropic(model="claude-opus-5-5")
embed_model = HuggingFaceEmbedding(model_name="BAAI/bge-base-en-v1.5")

Settings.llm = llm
Settings.embed_model = embed_model
Settings.chunk_size = 512

documents = SimpleDirectoryReader("data/paul_graham").load_data()
```